A commercial insurance sales lead with no programming background assumed that ranking thousands of customers with AI would require an engineer to write the instructions. Travis Bryant, Head of US Mid-Market GTM at Anthropic, says none of the prompts behind his 4,000-account scoring in Claude Cowork were technical. He followed a repeating pattern. First he told Claude what dimensions to score on. Then he ran a test territory and checked the output. Next he adjusted the weights, meaning how much each dimension counts, in plain English. His example of such an adjustment is: "I think D4 is probably weighted a little heavy; bring it down a bit". After that he ran the next territory.